An organization that runs single sign-on (SSO) through Okta can let Okta decide who gets access to connectors in Claude. Okta is the supported identity provider for this, and others are coming soon. Teams on a Team or Enterprise plan that prefer to skip identity provider setup can look at Claude-issued auth, a beta option that involves no identity provider at all. The route that depends on SSO and a supported provider is called IdP-managed auth, and both options fall under Enterprise-managed auth.